Amara's client for a library catalog sends three lookups at once, and the answers keep landing on the wrong search box. Her code stamps every outgoing call with the number 1, and an older helper function sends `null` when it has nothing better.

Both habits break the request ID rules of the Model Context Protocol (MCP), specification version 2026-07-28. A request, the message a client sends to start an operation, MUST include an ID that is a string or an integer. MCP is stricter than base JSON-RPC here: the ID MUST NOT be `null`. It also MUST NOT match the ID of any other request that the sender has issued and not yet received a response for.

Amara replaces the constant with a counter, so three pending lookups carry 1, 2 and 3. A result response includes the same ID as its request, so she can route each answer correctly.